**Searched `AnthropicBeta` for "context editing" and found nothing. What's the constant called?**

*Java, Anthropic SDK. Looking for the flag and a minimal request.*

The constant uses a different phrase: `AnthropicBeta.CONTEXT_MANAGEMENT_2025_06_27`. Context editing is a beta feature, so in the Anthropic Java SDK you add that header with `.addBeta()` and send the request through `client.beta()`:

```java
AnthropicClient client = AnthropicOkHttpClient.fromEnv();

BetaMessage message = client.beta().messages().create(
    MessageCreateParams.builder()
        .model(Model.CLAUDE_OPUS_5_6)
        .maxTokens(1024L)
        .addBeta(AnthropicBeta.CONTEXT_MANAGEMENT_2025_06_27)
        .addUserMessage("Hello, Claude")
        .build());
```

Import `AnthropicBeta` from `com.anthropic.models.beta`, and take both `BetaMessage` and `MessageCreateParams` from `com.anthropic.models.beta.messages`. The client in this example is built by `AnthropicOkHttpClient.fromEnv()`, and the reply comes back as a `BetaMessage`.